A static-site hosting startup plans a docs-fixing agent on AWS. The plan says that it pulls in a customer's code repository, pings the startup's server when it finishes, and consults a second agent for advice.

Checked against Claude Managed Agents on Amazon Bedrock (beta), all three items need rethinking. GitHub repository resources, webhook notifications and advisors are not available there. Also missing are credential vaults, Dreams, dynamic workflows, fast mode and session outcomes.

Several agents can still work together, but only through the `coordinator` multiagent type; `multiagent_20261001` is unavailable. In a coordinator's session, subagents run as the session's IAM role, not their own agent's. AWS's "Add tools and skills" page has sample `coordinator` requests, and its "Claude Managed Agents preview availability and limitations" page covers further differences and what to use instead.